The `cold-start-interview` skill in Anthropic's `commercial-legal` plugin (Commercial Counsel, repository anthropics/claude-for-legal) handles escalation differently for a solo practitioner or a small firm without a hierarchy. Claude skips or reframes the internal approval chain. Instead of asking "who approves above your threshold," it asks "when do you call in outside counsel or a colleague for a second opinion." For these users escalation maps to "consult" rather than "route for approval," and the `## Escalation` table in the practice profile, the plugin's written record of how the team works, shows consult triggers instead of internal approval levels.